Code review at a moving company turned up the same assumption in four services that draft packing checklists: each author treated the AI's reply as one string.

In the Anthropic SDKs, a Messages API reply carries its content as a collection of blocks. Python and TypeScript call it `message.content`; C# and Go capitalize it as `message.Content`. The Claude API quickstart loops over the collection and confirms that a block is text before reading it, which leaves Claude's answer as the program's output.

| SDK | Check inside the loop | Text |
|---|---|---|
| Python | `block.type == "text"` | `block.text` |
| TypeScript | `block.type === "text"` | `block.text` |
| C# | `block.TryPickText(out var textBlock)` | `textBlock.Text` |
| Go | `textBlock, ok := block.AsAny().(anthropic.TextBlock)` | `textBlock.Text` |

The Python service's fix looks like this:

```python
for block in message.content:
    if block.type == "text":
        print(block.text)
```